Agent lookup on resume in Claude Code follows a fixed order for a session that ran a custom agent (set with `--agent` or the `agent` setting). Claude Code first searches the session's original directory, but only when you have trusted that workspace, and then searches the directory you resume from. If neither has an agent by that name, the "no longer available" warning lists just the directories that were searched. This two-step order applies from v2.1.216.